**Fresh plugins and returning to a worktree in Claude Code**

Upstream changes to a plugin reach Claude Code only once a fresh copy is fetched. To keep plugins current, the March 20, 2026 release, version 2.1.81, re-cloned ref-tracked plugins each time they loaded. That version also put users back where they had been working: if a session had been in a worktree, resuming it returned to the same worktree.